**Reading a model's retirement date in the Claude API**

The List Models endpoint of the Claude API (`GET /v1/models`) describes each model with an object in the `data` array. The sample response in the API reference identifies its one entry this way (other fields omitted):

```json
{
  "id": "claude-opus-5-5",
  "display_name": "Claude Opus 5.5",
  "lifecycle": "active",
  "line": "opus",
  "type": "model"
}
```

Two fields in such an object concern retirement, and they answer different questions.

`lifecycle` reports where the model stands now. Its value is `active`, `deprecated` or `retired`. A deprecated model can still be called by organizations with existing access but is closed to new adopters. A retired model is no longer available, and inference requests that name it fail.

`retires_at` reports a plan. When it has a value, that value is an RFC 3339 datetime string holding the retirement date that is currently scheduled. The date is provisional, because the schedule can be revised at any point until the retirement takes place. The field is `null` in two situations: while the model is `active`, and while no retirement has been scheduled. A `null` therefore does not prove that a model is active.

The two fields can seem to disagree. Suppose a model has `lifecycle` set to `deprecated` and a `retires_at` date that passed last week. That model has not been retired; its retirement is overdue. A program that needs to know whether retirement has happened reads `lifecycle` and looks for `retired`. Comparing `retires_at` with the clock gives the wrong answer in this case.